**Q: I keep seeing "Claude Managed Agents" mentioned and I'm new to all this. What is it, in plain terms, and what does it take off my plate?**

A: Claude Managed Agents is Anthropic's suite of composable APIs for building and deploying production-grade agents at scale. Anthropic lists three things that it handles for the customer: secure sandboxing, authentication and tool execution. The sandbox is the isolated environment where the agent's work happens. So a team that builds on Managed Agents gets that environment, the authentication and the running of the agent's tools handled for it. The description comes from Anthropic's September 28, 2026 post about its agent-security collaboration with NVIDIA.